**Removing a Claude Tag Bundle from Slack**

To take a Claude Tag Bundle off a Slack workspace or channel, a client sends the request below with the `bundle_id` and the `target_id` of the attachment, which is called a Bundle Target. Sending the same request a second time, after the Bundle has been detached, gets a 404 response. Anthropic's beta Claude Tag API calls this operation Detach Bundle.

```
DELETE /v1/organizations/claude_tag/bundles/{bundle_id}/targets/{target_id}
```